AI Fluency for Scientists (beta), a Claude Academy course for life scientists, is organized into six sections, in this order:

1. Lay the groundwork
2. Give AI the context and goals it needs
3. Build good habits for working with AI
4. Learn to work agentically
5. Find the edge of Claude's evolving capabilities
6. Set benchmarks for the progress that matters to you